To learn what a freshly issued key can do, a solar installer's setup wizard calls each endpoint of Anthropic's Compliance API in turn and notes which ones answer 403. The developer assumes that rejected probes cost nothing.

Most of them do cost something. When a valid key lacks the scope (the permission) that an endpoint requires, the request consumes one unit of rate-limit quota before the 403 comes back. Many installs probing at once therefore eat into the 600 requests per minute shared by the parent organization. The Security posture endpoint is the exception: it checks scope before the rate limit, so its scope 403 uses no quota.

The wizard should count its probes as real traffic and avoid retrying a 403. The remedy is a key that carries the missing scope, followed by a resend.